**Where are the release notes for the Anthropic C# SDK?**

*I checked the top-level changelog of anthropics/anthropic-sdk-csharp and found no versions at all. Does this SDK just not publish release notes?*

It does publish them, one package at a time. The Anthropic C# SDK repository is a workspace of several packages, and every package maintains its own changelog with its release notes and version history. The changelog at the root of the repository only lists the packages, which is why you saw no version entries there.

Go to the changelog of the package that you use. Changes to the core SDK are recorded in the `Anthropic` changelog, changes to the Bedrock provider in the `Anthropic.Bedrock` changelog, and likewise for `Anthropic.Foundry`, `Anthropic.Vertex`, `Anthropic.Aws`, `Anthropic.GoogleCloud` and `Anthropic.Mcp`.